An advisor who keeps her firm's analytics account tidy wants to know whether preparing for a meeting left anything new behind in her systems.

The `/pre-meeting` skill in Anthropic's Claude for Financial Advisors plugin tells Claude to report anything the run created or renamed in a connected system, usually the saved portfolio in the analytics platform. The report comes unprompted, just before the closing set of offers, with one short line per write in the advisor's language. The skill's example reads: *"Along the way, in order to generate these materials, I created the Henderson Family — Pre-Meeting 2026-09-25 portfolio for you in [system]."*

Naming the item and where it lives lets her find it later, which matters because the plugin has no tool that deletes it. Only writes that actually happened are listed, and the line is a report, not a request for approval.